A backend engineer at a software company runs a help tool that looks up documentation passages and answers questions from them. It works, but it too often fetches the wrong passages, and she wants to know which search methods to try next.

Her tool is a retrieval-augmented generation (RAG) system, and the Claude Cookbooks guide "Retrieval Augmented Generation with Contextual Embeddings" is about improving the performance of one. Contextual embeddings are made by adding relevant context to each document chunk before embedding it. The guide teaches how to use them with three methods: semantic search (matching by meaning), BM25 search (ranking by keyword matches), and reranking (reordering the retrieved results).

To work through it, she opens the guide's directory under `capabilities` in the GitHub repository anthropics/claude-cookbooks and follows `guide.ipynb`, using the code, data, and evaluation scripts that the guide includes.